# Decision guide: when and how to fan out in orchestration mode

Anthropic's orchestration mode example for the Claude API (Python SDK, `claude-opus-5-6`) gives the model a custom `Workflow` tool that runs subtasks as parallel subagents. Mid-conversation system messages, on models and platforms that support them, switch the mode on and off. The tool's description answers four questions for the model.

## Is a workflow allowed?

| Situation | What the description instructs |
|---|---|
| Mode not confirmed on, no explicit request | Leave the tool unused |
| User explicitly asks for a workflow | The tool may be used |
| Mode on, substantive task | Author and run a workflow by default |
| Mode on, conversational turn or trivial mechanical edit | Work solo |
| System message says the mode is off | Return to the opt-in rule |

The default behavior while the mode is on is called standing consent, and it includes a lean toward checking findings adversarially.

## Where does the work begin?

A hybrid approach is the suggested default. The model scouts inline to discover the list of work, and then fans out over that list.

## How many subtasks?

Each subtask should cover a distinct concern, component or question. Slicing per line or per file section is the wrong grain. The count follows the request: a focused review of a module of a few hundred lines seldom calls for more than about ten, and a broad audit of a large codebase can justify a higher number.

## Which quality pattern fits?

- **Adversarial verification** suits findings that might be wrong. A second wave of agents tests the first wave's findings against the source.
- **A completeness critic** suits coverage that might have gaps. One agent searches for what the others missed.
- **Multiphase sequencing** suits work done in stages. Understand, design, implement and review are separate workflow calls, with results read between phases.